Curious about what arrives while Claude is still answering, the developer of a gardening Q&A tool wants to log each piece of a response as it comes in. He needs this in both a plain script and an async server.

Passing `stream=True` to `messages.create` in the Anthropic Python SDK streams the response over Server-Sent Events (SSE). With the synchronous client:

```python
from anthropic import Anthropic

client = Anthropic()

stream = client.messages.create(
    max_tokens=1024,
    messages=[{"role": "user", "content": "When should I prune roses?"}],
    model="claude-opus-5-6",
    stream=True,
)
for event in stream:
    print(event.type)
```

`AsyncAnthropic` offers the exact same interface. In the server he creates `client = AsyncAnthropic()`, writes `stream = await client.messages.create(...)` with identical arguments, and loops with `async for event in stream:`, printing `event.type` as before.